**A long response that stops early**

When a long response from Claude for Government is cut off, one possible cause is on the client's side: it went 30 seconds without reading. After a gap that long, the response is ended by the API. This behavior was introduced in Claude for Government release 2026.11.04.1.